**Using Opus for plan mode and Sonnet for the rest**

Splitting work between two models, with Opus active only in plan mode and Sonnet handling everything else, became a selectable option in Claude Code 1.0.77. A few releases before that, in version 1.0.69, Claude Code's Opus model had been upgraded to Opus 4.1. The split is chosen in `/model`, and its name is Opus Plan Mode.